**Design note: a reasoning panel for a Claude application**

*Goal.* The interface gets a panel that shows a summary of Claude's thinking, the reasoning it does before replying, fed by streaming thinking summaries.

*Hosting.* The choice of platform is open, since the feature has stable status on all of our candidates: Microsoft Foundry, Claude Platform on AWS, Amazon Bedrock, Amazon Bedrock (bedrock-runtime), the Claude API, and Claude Models on Google Cloud in both its Google managed and Anthropic managed forms. For the record, the feature is also eligible for zero data retention (ZDR), subject to restrictions on Covered Models.

*Model selection.* The configuration accepts only IDs that support the feature. They are `claude-fable-5-2`, `claude-mythos-5-2`, `claude-fable-5-1`, `claude-mythos-5-1`, `claude-fable-5`, `claude-mythos-5`, `claude-mythos-preview`, `claude-opus-5-6`, `claude-opus-5-5`, `claude-opus-5`, `claude-sonnet-5-6`, `claude-sonnet-5-5`, `claude-sonnet-5`, `claude-haiku-5-5`, `claude-haiku-4-5-20251001`, `claude-opus-4-8`, `claude-opus-4-7`, `claude-opus-4-6`, `claude-sonnet-4-6` and `claude-opus-4-5-20251101`.

*Rendering.* The panel appends whatever arrives and does not count on a steady flow. Thinking can land as a large chunk, go quiet, and resume, so a pause is treated as normal and not as a failure.

*Late summaries.* Two supported models need extra handling. Claude Opus 5.6 (`claude-opus-5-6`) and Claude Sonnet 5.6 (`claude-sonnet-5-6`) send the summary after reasoning is over, which leaves the panel with no summary to show until then. For those models the design uses thinking titles to display status during the wait.